A developer at a ticketing company copied a sample workflow for AWS-backed security scans and noticed that it points at a region where his team runs nothing. He wants to move it and needs to know which lines are affected.

The Amazon Bedrock sample for the Claude Security plugin's GitHub Action uses `us-west-2`. For another region, he changes `aws-region` in the `aws-actions/configure-aws-credentials@v4` step. He then checks that region's prefix. If it is not `us.`, the prefix has to change in three more places: both model lines and the IAM role's policy. These are the model lines as the sample gives them:

```yaml
          default_sonnet_model: us.anthropic.claude-sonnet-5
          default_opus_model: us.anthropic.claude-opus-4-8
```

In the policy, the prefix appears in `arn:aws:bedrock:*:*:inference-profile/us.anthropic.claude-*`. If the new region's prefix is still `us.`, changing `aws-region` is the only edit.